**Knowing when a response in VS Code can cost more**

A slower, more expensive response is possible on the first message you send after the prompt cache expires. The Claude Code VS Code extension lets you see this coming, because it tracks the expiry in the prompt box where you write to Claude. The indicator to watch for the prompt cache is the clock icon.